Work that has to be kept does not belong in the Cloudflare Worker variant of the self-hosted sandbox demos in anthropics/claude-quickstarts. Files that the agent writes there exist only in a Durable Object's memory and disappear on eviction of the object. The README positions this variant as a reference for the runner API instead of a place for storage.